**Adaptive thinking with tool use on Claude Platform**

Adaptive thinking, a way of using Claude's reasoning feature on Claude Platform, can be combined with tool calls. The combination works with one tool call or with several. Using thinking with tools gives the application a job to do: the thinking blocks, which carry Claude's reasoning, need to be passed back correctly. Anthropic's cookbook entry "Use thinking with tools" covers both the combination and the passing back of thinking blocks.